**Q: I'm new to Claude Code plugins. Slash commands make sense to me because I type them, but how do skills, hooks and MCP servers get set off?**

Each of the three responds to a different kind of match. The component-patterns reference in the plugin-structure skill, part of Anthropic's plugin-dev plugin, describes them under the activation phase, which is what happens when components are used:

- **Skills:** when the task context matches a skill's description, Claude Code loads that skill.
- **Hooks:** when an event occurs, Claude Code calls the hooks that match it.
- **MCP servers:** when a tool call matches a server's capability, Claude Code forwards the call to that server.

So a skill is matched on its description, a hook on an event, and an MCP server on the capability that a tool call needs.